Easier upgrades are the stated reason for placing calls to SDK helpers behind adapter methods in a Zoom Video SDK Flutter app. Two other recommendations accompany it: the mapping from events to state belongs in one central place, and the SDK's enums and errors are to be handled as versioned contracts. All three come from the design guidance on the SDK Architecture Pattern page of the partner-built Zoom plugin's video-sdk skill, in Anthropic's knowledge-work-plugins GitHub repository.